The head of operations at a regional distributor has been asked to name a first project for Claude's Skills feature, which gives Claude packaged instructions and code for specific tasks. She wants to know what kinds of work it is commonly used for before she picks one.

The Claude Skills Cookbook sorts common use cases into three groups. Financial reporting covers automated quarterly reports, budget variance analysis and investment performance dashboards. Data analysis includes Excel-based analytics with complex formulas, pivot table generation, and statistical analysis and visualization. Document automation takes in branded presentation generation, compiling reports from multiple sources, and converting documents across formats. Her team's habit of assembling one report from several departments' files falls under document automation, while its comparison of budgeted and actual spending is budget variance analysis, in the financial reporting group.